A cloud engineer's deploy script, run by Claude Code inside the sandbox, can no longer find his saved SSH login. His admin asks whether Claude Desktop users are affected too.

Claude Code 2.1.341 changed sandboxed commands so they no longer read saved SSH, cloud and similar logins by default. He can allow one login with `sandbox.filesystem.allowRead`, or all of them by setting `sandbox.credentials.preset` to `"none"`.

In Claude Desktop, that release paused the hiding of saved logins, with two exceptions: when telemetry is off, and on third-party providers where Claude Code's own settings turn on the sandbox. To keep access, Desktop admins set `sandbox.credentials.preset` to `"none"` in managed settings. The changelog attaches a warning: without `parentSettingsBehavior: "merge"`, any setting there turns the sandbox off.